**Claude has our design system and mostly gets it right, but it keeps putting our accent color in places it doesn't belong. How do I get the rule to stick?**

Write the rule in that color's usage note. A usage note is guidance you leave on the design system's page, and it tells Claude how to use a color, a type style or a component, as well as when not to. This is the fix whenever Claude repeatedly misuses a single color or component. For components, Claude reads the note before it builds with that component. Design systems in Claude are in beta on Pro, Max, Ultra, Team and Enterprise plans.